`requireMention: true` is the default for guild channels enabled in the Claude Code Discord plugin. Under it, the bot responds only when it is @mentioned or replied to. Two flags on `/discord:access group add` adjust what triggers the bot:

```
/discord:access group add 846209781206941736 --no-mention
/discord:access group add 846209781206941736 --allow 184695080709324800,221773638772129792
```

With `--no-mention`, every message in the channel is processed. With `--allow`, only the members whose user IDs are listed can trigger the bot.